**Glossary: four Claude API terms from the winter of 2025–2026**

**Data residency controls.** These let a developer specify where model inference runs. The request parameter is `inference_geo`, which Anthropic introduced on February 5, 2026. US-only inference was offered at 1.1x pricing, and that offer applied to models released after February 1, 2026.

**Dynamic filtering.** This capability of the web search and web fetch tools was added on February 17, 2026. Code execution filters the results first, and only the filtered results reach Claude's context window. The stated benefits were better performance and a lower token cost.

**Effort parameter.** Effort sets how many tokens Claude spends by trading the thoroughness of a response against efficiency. It first appeared on November 24, 2025 as a beta for Claude Opus 4.5. On February 5, 2026 its beta header stopped being required and support extended to Claude Opus 4.6.

**Tool search tool.** An application with a large catalog of tools can use this tool so that Claude discovers tools dynamically and loads them on demand. Its beta began on November 24, 2025, and it required no beta header as of February 17, 2026.

Three of these entries concern what enters or leaves the model, each at a different point. The tool search tool governs which tools get loaded, dynamic filtering governs which web results arrive in context, and effort governs how thorough the response is. The `inference_geo` parameter answers a separate question about location, and it reaches the bill through a price multiplier.